# Handoff memo: running our Claude trial on the OpenAI SDK

You are taking over the trial that sends our ticket-tagging prompts to Claude. Here is what to know.

**Scope.** We use Anthropic's OpenAI SDK compatibility layer because a few code changes let our existing client call the Claude API. It exists chiefly for testing and comparing models, and for most use cases it isn't regarded as production-ready or long-term. It is intended to keep working without breaking changes, but Anthropic prioritizes the native Claude API. If the trial goes well, plan on the native API, which offers the best experience and the complete feature set, including citations, PDF processing, prompt caching, and thinking.

**Access.** Three settings differ from our OpenAI setup: the base URL (`https://api.anthropic.com/v1/`), a Claude model name, and a Developer API key from the Claude Console. Ours is a service account key scoped to the organization, so each request also needs the `anthropic-workspace-id` header; we set it as a client default. An organization-scoped personal key has the same requirement.

**Tools.** Keep `tool_choice` at `"auto"`. Forcing a call, with `"required"` or a named function, triggers a 400 error on some models.

**JSON results.** When a `response_format` request comes back with `finish_reason: "length"`, don't parse it. The JSON can be incomplete or absent, and on models later than Claude 5.5 that value can also signal a schema mismatch. Resend with `max_tokens` or `max_completion_tokens` raised. If the same finish reason returns, quit resending and compare the keys and values that the prompt asks for with those in the schema.